Refreshing the page should not undo a Canopy user's choices: the dark theme stays on, the default project loads by itself, and a collapsed sidebar remains collapsed. Changing from Light to Dark takes effect at once, and picking a different date format changes how dates appear on issues. All of these are checked by scenario 12, the preferences scenario, in `prompts/canopy/BUILD_PLAN.md`, which specifies the JIRA-like Canopy app in the archived GitHub repository anthropics/riv2025-long-horizon-coding-agent-demo.